An agent that playtests a puzzle game receives new actions as it clears levels: first move and inspect, later teleport. The studio's TypeScript code edits the tool list between steps of the loop.

That collides with a default of the beta tool runner. In SDK releases with the message thread helper (`@anthropic-ai/sdk` 1.2.0 or later, Python `anthropic` 2.2.0 or later), on platforms that support threads, the runner uses a message thread, a beta server-held conversation on which `system` and `tools` can't change between turns.

One option is a new runner, and so a new thread, for each change. The other is turning the thread off when the runner is created:

```
TypeScript: toolRunner({ ..., thread: false })
Python:     tool_runner(..., thread=False)
```

If the conversation carries over on a model such as Claude Opus 5.6, the change invalidates earlier `thinking` and `redacted_thinking` blocks, and a new thread's create request can return a 400. Leave those blocks out.